After a services agreement is signed, a contract administrator has to record what her company committed to, who is responsible for each item, and how far along it is. She would like to do this from Claude, attached to the agreement's entry in Ironclad.

The Ironclad Contracts plugin in the Claude marketplace supports this through its Obligation Management tools. With them she can create, read, list and update contractual obligations tied to Ironclad records. Each obligation carries a type, name, description, status and owner, so the responsible colleague goes in as owner and progress goes in as status.

Two conditions apply. The Obligation Management tools require Ironclad's Obligations add-on, so she should confirm that her company has it. Access also follows the same repository-record permissions as the Ironclad product itself.